# Troubleshooting: "I can't find the Claude Code feature for this"

Some dead ends with Claude Code, Anthropic's agentic coding tool, come from not knowing which feature is meant for the job. Match your situation to an entry below.

**Symptom:** A session is underway on your computer, you need to leave, and you want to keep working from your phone.
**Fix:** Use Remote Control. For continuing a local session from a phone or some other device, it is the best option.

**Symptom:** The problem appears in your running web application, and you want Claude Code's help debugging it there.
**Fix:** Use the Chrome integration, which is Claude Code's best option for debugging live web applications.

**Symptom:** Pull requests are reviewed only when someone remembers to ask Claude Code to look at them.
**Fix:** Use GitHub Code Review. It gives automatic code review on every pull request.

**Symptom:** People copy bug reports out of Slack by hand so that a developer can turn them into pull requests.
**Fix:** Use Claude Tag, which routes Slack bug reports to pull requests. Mention `@Claude` in Slack with the report, and a pull request comes back.

**Symptom:** You want Claude Tag but are unsure whether your account qualifies.
**Check:** Look at your plan. Claude Tag is available on Team and Enterprise plans.